**Logs show retries, yet the timings look clean**

During a speed project on a Claude API app, some eval tasks are retried, and a developer suspects that these retries explain the slowest results. The recorded timings cannot settle the question by themselves. Keep a separate record of each failed attempt and of each wait before a retry so that their share of the slow tail is visible. The extra record is needed because the eval runner scaffold leaves both out of `latency_s`.